**Q: Practically, how do I start a grading run for an On-Call Kit replay?**

Anthropic's On-Call Kit gives mechanics per surface in `eval/replay.md`. In Claude Code, open a new session (fresh terminal, same repo). In Slack, start a new thread, and never grade in the thread that produced the diagnosis. On either surface you paste the same three-part prompt:

```
You are grading an on-call diagnosis you did not write. Here
is what was knowable at detection: [...]. Here is the diagnosis:
[...]. Here is what actually happened: [...]. Grade ✅/⚠️/❌/🚫 per
eval/replay.md and argue for the LOWER grade where torn.
```

The symbols stand for Correct, Partially correct, Wrong and Harmful. A human confirms the final grades.